**Q: Bedrock. How do I turn off the server-side auto mode classifier in Claude Code?**

Set the environment variable `CLAUDE_CODE_AUTO_MODE_SERVER` to `0`:

```bash
export CLAUDE_CODE_AUTO_MODE_SERVER=0
```

Claude Code 2.1.278 (September 19, 2026) made the server-side classifier the default for auto mode, and this variable was the opt-out on Bedrock, Vertex, Foundry and gateways. The new default also applied to Claude API and Enterprise users, but the opt-out was listed only for those four kinds of deployment.

Consider the cost before you opt out, because the server-side classifier is the one that does not charge for classifier overhead. The `Auto mode server` row in `/status` shows whether the current session's classifier runs on the server.